**Decision Guide: Which Part of the JuzPost Plugin Fits the Job**

The JuzPost - Social Media Scheduler plugin for Claude divides its work among two skills (named components that each cover an area of work) and two slash commands. The situations below show which one applies.

**JuzPost is not connected yet, or the connection has dropped.** This belongs to the setup skill, which connects or reconnects JuzPost. Sign-in trouble, a disconnected connector (the link between Claude and JuzPost), and workspace or access problems with the JuzPost tools fall to it as well.

**You need to pick the workspace, or want to know what the service offers.** The setup skill covers both. It picks the workspace, and it answers the question "what can JuzPost do".

**You have a short brief for exactly one post.** Use `/post`. The command drafts one social media post from the brief and schedules it with JuzPost, with confirmation before the post is scheduled.

**You want posts drafted, scheduled or published.** The social-media-scheduler skill does all three with JuzPost, and confirming with the user is part of how it works. Its destinations are YouTube, Instagram, Facebook, TikTok, X, LinkedIn, Pinterest, Bluesky, Threads, Tumblr and WordPress.

**You want to see where your posts stand, or why one failed.** Run `/queue`. It displays the JuzPost queue, covering scheduled, failed and draft posts, and it gives the reason for any failure.